**`$client->beta->models` (Claude PHP SDK)**

`$client->beta->models` is where PHP code sends beta headers on Models requests under API version `2026-10-21`:

```php
$page = $client->beta->models->list(betas: [$beta]);
```

The non-beta `$client->models->retrieve()` and `$client->models->list()` reject the argument and throw `Error: Unknown named parameter $betas`. Its removal also affects callers of those two methods who pass arguments by position, since `workspaceID` and `requestOptions` both shift one place earlier.